When a furniture retailer adds an email domain for a new brand, a script is supposed to confirm that Claude's settings include it. The developer plans to split the text shown for the "Allowed email domains" control, currently "example.com", on commas.

That text is `current_value` from the Security posture endpoint of Claude Platform's Compliance API (`GET /v1/compliance/organizations/{organization_id}/security_posture`). Like `desired_state`, the recommended value, it is English display text such as "On" or "Off", and its wording can change. For comparisons in code, take the control's `setting_name` (here `allowed_invite_domains`) and look it up as the `name` of an entry in the same organization's effective settings.

The script should allow for three cases. The lookup can find nothing. Two controls can share one `setting_name`, so it does not identify a control. And `setting_name` is `null` when a control reads no effective-settings entry, as with `oauth_conditional_access`.